**Authentication for a public MCP server**

Authentication, the formal name for sign-in, keeps outsiders from calling the tools of an MCP server that is hosted at a public URL. The server needs this protection for itself. Users already sign in to the Claude app, but that login doesn't extend to the MCP server, because anyone who finds the URL can call its tools from a script without going through Claude. Some kinds of authentication also tell the tools which person is using Claude. Decide who can use the server before you host it publicly.